No exception, no more events, and yet the agent may still have work under way: a quiet Claude Managed Agents event stream can be ended by the server without any error. A client should therefore note why its loop stopped. Seeing `session.status_terminated` is a valid finish, and so is a `session.status_idle` event whose stop reason is anything but `requires_action`. Any other ending, whether a throw or a stream that simply ran out, calls for another lossless stream reconnect: open the stream, read the history, and dedupe by event ID.